Rotating a secret from a deployment pipeline, reviewing what Claude can sign in to from Slack, and cutting off Claude's use of one key are all jobs that software can perform. A secrets manager can take part too, both adding credentials and replacing their secrets. For Claude Enterprise organizations, the only ones eligible, the tool for this work is the set of Bundle credential operations in the beta Claude Tag API, which act on credentials stored in a Claude Tag Bundle.